Taking a calling plan away from a Zoom Phone user requires the plan type in the URL: `DELETE /phone/users/{userId}/calling_plans/{planType}`, operation ID `unassignCallingPlan`. Giving a user a plan and changing it share one shorter path, `/phone/users/{userId}/calling_plans`. The Zoom plugin in anthropics/knowledge-work-plugins lists the update as a `PUT` named `updateCallingPlan` and the assignment as a `POST` named `assignCallingPlan` in its Zoom Phone API reference.